Which safety terms should be spelled out at the back of the protocol? A pharmacovigilance specialist asks this while checking a draft drug study, because site staff will read those short forms whenever a participant has a bad reaction.

Anthropic's clinical-trial-protocol skill, in the anthropics/healthcare GitHub repository, offers a starting point. Step 4 gives Claude an example abbreviation list for Section 10.14, and its safety entries are AE (Adverse Event), SAE (Serious Adverse Event), SUSAR (Suspected Unexpected Serious Adverse Reaction), CTCAE (Common Terminology Criteria for Adverse Events), MedDRA (Medical Dictionary for Regulatory Activities), SOC (System Organ Class), DSMB (Data Safety Monitoring Board), ULN (Upper Limit of Normal) and WOCBP (Women of Childbearing Potential).

The skill asks for every abbreviation used in the protocol, in alphabetical order. The specialist can therefore compare the generated list against the draft's own text, since the sample is only an example.